**Does the Zoom plugin for Claude have anything for debugging a React Native video app?**

Yes. The Zoom plugin is a partner-built Claude plugin in the GitHub repository anthropics/knowledge-work-plugins, and its `video-sdk` skill includes a React Native troubleshooting guide titled "Common Issues." The file is `partner-built/zoom-plugin/skills/video-sdk/react-native/troubleshooting/common-issues.md`.

Seven problem areas are covered: session joins that fail, event callbacks that appear inconsistent, helper methods that return unexpected errors, platform build and runtime issues, Android native builds that fail on deep Windows paths, a Metro error that cannot resolve `@zoom/react-native-videosdk`, and an Android SDK or adb that the React Native CLI does not detect. Most entries are short checklists, while the Windows and Metro entries describe a symptom and then a fix.